In a large monorepo, a worktree created with `claude --worktree` can be limited to just the directories a user needs. Claude Code does this through git sparse-checkout, controlled by the `worktree.sparsePaths` setting that version 2.1.76 introduced. Users passing several plugin directories faced a change in that same release: to support subcommands, each directory now needs its own `--plugin-dir`, because the flag takes a single path.